**I'm fairly new to managing Claude for my company and still working out which sessions are relevant to me. What topics did Anthropic plan for its October 2026 look-back webinar?**

The agenda that Anthropic announced for "Claude Rearview Roadmap Review: October 2026," listed for Oct 22, 2026, covered which recent launches were ready to turn on, along with the admin settings that came with them. It also took in what had changed across three areas: Claude apps, enterprise controls and the Claude Platform. Attendees were to learn where to find setup guides for everything the webinar covered.